Owen, a technical writer, wants a CI step that hands instructions to an AI coding tool. Some of his instructions are one line long, and one fills a whole page that he would rather keep in its own file.

The Claude Code Base Action handles both. It is a GitHub Action that runs Claude Code, and a step includes it with `uses: anthropics/claude-code-base-action@beta`. Under `with:`, short text goes directly in the `prompt` input, and a file path goes in `prompt_file`:

```yaml
- name: Run Claude Code with direct prompt
  uses: anthropics/claude-code-base-action@beta
  with:
    prompt: "Your prompt here"
    anthropic_api_key: ${{ secrets.ANTHROPIC_API_KEY }}

- name: Run Claude Code with prompt file
  uses: anthropics/claude-code-base-action@beta
  with:
    prompt_file: "/path/to/prompt.txt"
    anthropic_api_key: ${{ secrets.ANTHROPIC_API_KEY }}
```

Owen can use the first form for his one-liners and the second for the long document.